A researcher unsure how to phrase requests to Claude for single cell analysis with the 10x Genomics desktop extension can consult published sample prompts and best practices for prompting. Someone with questions about getting access to the integration will find further details in the same place. Both kinds of material are collected in the 10x Genomics MCP Server Documentation.